Andre has built a dozen sets of formatting instructions for his finance team's workbooks and wonders whether Claude receives all of that text every time someone asks a simple question.

In Claude for M365 these are skills, and they are sent in two stages. Every chat request includes the name and description of each skill that is turned on. When Claude uses a skill, the add-in also sends that skill's instructions and Markdown files.

With a Claude account sign-in, each request additionally carries the name and description of each plugin that the user has turned on, together with the names of the plugin's skills and connectors. In that setup, the organization's Claude settings can turn skills off, which stops both the skill descriptions and the plugin descriptions. A skill of Andre's that is turned on but unused contributes only its name and description.